Ai-jen Poo, Co-founder and President of the National Domestic Workers Alliance (NDWA), defended giving up conversation data from NDWA's AI tool Ask Aya, which is deleted after seven days. She argued that worker organizations like NDWA are one of the last institutions that working people actually trust. "So it's worth not having that data, because that trust is worth more than anything," she said.